A mid-conversation system message is a `role: "system"` entry added inside the `messages` array of the Claude Messages API. On Claude Sonnet 5.5 and Claude Haiku 5.5, one position for it is unreliable: directly after a tool result. Both models are trained to resist prompt injection arriving through tool results, and a system message in that spot may be read as untrusted text. When that happens, the model ignores it.